Someone who wants Claude Code to repeat the same job without setting it up each time can save the prompt, the repository or repositories to work in, and the connectors to use as one package that runs by itself. That package is a cloud scheduled task, a research preview feature. People who remember "routines" in Claude Code are thinking of the same thing: routine is the former name, and it is still visible in places.